**Q: Is it true that launch-your-agent kicks agents off with a grading loop by default? I'd also like tutorials on memory and on multi-agent setups.**

Yes. The skill's example bank calls Outcomes, the grade-and-revise loop, "our default kickoff pattern," and the Claude Managed Agents tutorial that teaches it is CMA_verify_with_outcome_grader. For memory, CMA_remember_user_preferences teaches memory stores that carry across sessions, using the case of learning and recalling customer preferences. For several agents working together, CMA_coordinate_specialist_team builds a multiagent coordinator with three scoped specialists. All three are listed as guided tutorials in the bank, which was collected on 2026-06-14.